An upper limit of 120 applies to the number in any freshness-reminder answer, which must read `N days`, `N months` or `N years` with N a positive integer. These answers say how long material bundled in a community legal skill is trusted before a reminder to verify it. Claude is told to refuse loose prose and repeat the question. Users can give a separate value for each content category, or one figure that goes to regulatory content while category defaults cover the rest. These validation rules come from the cold-start-interview skill of the legal-builder-hub plugin in anthropics/claude-for-legal.